What a new OIDC federation rule authenticates as is typically "user", "oauth_app" or "service_account", and a kind outside those is logged exactly as given. The Claude API's compliance feed (`GET /v1/compliance/activities`) stores this in `target_type`. Five other fields are also non-optional in the same record: the rule's own tagged ID in `federation_rule_id` (such as "fdrl_..."), the trusted issuer in `federation_issuer_id`, the boolean `applies_to_all_workspaces`, `oauth_scope` and `actor`. The activity that carries them is `platform_federation_rule_created`.